# A remote session transcript is a partial record

Claude Enterprise organizations use the Compliance API's remote session endpoints to read the transcripts of cloud sessions, Claude Tag sessions, and sessions in the new projects experience. A reader may expect a transcript to be a verbatim log with reliable authorship. Three properties make it less than that.

**Servers can contribute text.** Anthropic's servers may add text meant for Claude to a `user` message in any remote session. Part of that text is dropped from the transcript, and the part that remains is not always marked. In Claude Tag and the new projects experience, one visible form is the `<system-note>` tag inside a `text` block, which carries a note for Claude about how to handle the message or what changed in the session. The text between Anthropic-added tags may be omitted in part or in full without any field saying so. The tags survive, which yields pairs like `<system-note></system-note>`. An empty pair is not evidence of an omission, and because people can type these tags too, a review should read whatever sits between them.

**The `user` role covers more than people.** Claude Tag sessions can receive messages from other Claude sessions and Slack posts from other bots. Most appear as `user` messages carrying a `delivery` object, which states how the message arrived and, where recorded, its sender. The absence of `delivery` settles nothing: an app posting through a person's Slack account, or Claude answering from that person's own session, can also show up under `user`.

**Some products omit whole categories.** Claude Duet sessions, returned in beta, have transcripts whose gaps include Claude's side of voice calls, memory, internal tools, many other tools' inputs and results, helpline and election information banners, and Claude's earlier turns when the session was moved from another product.